An on-call engineer for a food-delivery support agent gets paged for anything in the 500 range. Some alerts clear by themselves, and she wants to know which ones the code should quietly try again.

Claude Managed Agents (beta) endpoints use two different codes here, each with its own `error.type` in the JSON error body. HTTP 529 `overloaded_error` means the service is temporarily overloaded, and the right response is to retry with backoff, waiting longer between attempts. HTTP 500 `api_error` means an internal server error occurred.

A handler can therefore send 529 responses into a backoff loop and record 500 responses separately. For a 500 that she decides to report to Anthropic, the `request_id` from the error body should go into the report, since it lets Anthropic trace the request end-to-end.